Amazon Bedrock, Claude Models on Google Cloud (Google managed), and Microsoft Foundry each add a linking step for a platform whose customers (end customers) apply to Anthropic for zero data retention (ZDR). Bedrock calls for linked AWS accounts, and the Google managed offering calls for linked Google Cloud projects. The platform can't unlink either kind by itself. On Microsoft Foundry, the platform asks its Anthropic account team to link its Foundry organization.